With signing close, a deal partner receives a completed table of contract terms produced by an agent and asks whether it can go straight into the disclosure schedule.

It cannot, according to the README of the `diligence-grid` managed-agent template in anthropics/claude-for-legal. That README warns: "Every cell is a lead, not a finding." A diligence grid is not a representation, a disclosure schedule or a diligence memo until a lawyer has read the underlying documents.

The verbatim quote in each cell exists so that verification goes quickly. For each cell, the reviewer reads the underlying document, checks the quote against it, and marks the `Verified` column. After that, a lawyer decides what goes into a rep (a representation), a schedule or a memo. The partner's team therefore works through the grid cell by cell before any of it is carried into deal documents.